**Where do I pass the permission mode when starting an Agent SDK query? I write both Python and TypeScript.**

In the Claude Agent SDK, the permission mode, which globally controls how Claude uses tools, goes in the query's options. Python uses `permission_mode` on `ClaudeAgentOptions`:

```python
import asyncio
from claude_agent_sdk import query, ClaudeAgentOptions


async def main():
    async for message in query(
        prompt="Help me refactor this code",
        options=ClaudeAgentOptions(permission_mode="default"),
    ):
        if hasattr(message, "result"):
            print(message.result)


asyncio.run(main())
```

TypeScript uses `permissionMode` in a plain options object:

```typescript
import { query } from "@anthropic-ai/claude-agent-sdk";

async function main() {
  for await (const message of query({
    prompt: "Help me refactor this code",
    options: { permissionMode: "default" }
  })) {
    if ("result" in message) console.log(message.result);
  }
}

main();
```

The package names differ too: `claude_agent_sdk` for Python imports and `@anthropic-ai/claude-agent-sdk` for TypeScript. Replace `"default"` with `dontAsk`, `acceptEdits`, `bypassPermissions`, `plan`, or `auto` as needed.